**New to Claude Code here. I just mangled the prompt I was writing with a wrong keystroke, and I haven't sent it yet. Is there an undo?**

There is. Press `Ctrl+_` to undo the last edit you made to the input. `Ctrl+Shift+-` is bound to the same action, so use whichever is easier on your keyboard.

The undo brings back two things: the text as it was before the edit, and the cursor position you had at that point, so you can carry on typing from the same spot. Avoid reaching for `Ctrl+Z` out of habit, because on Unix that key suspends Claude Code to your shell, and you then run `fg` to resume.